An IT lead at an architecture firm, Tomasz, is refreshing an old wiki page about Claude for M365. The page says that error reports contain the error message itself, while a colleague insists they don't. The firm's users sign in with Claude accounts.

Both statements were right at different times. Until November 2026, the error reports that Claude for M365 sent to Sentry with a Claude account sign-in also included the text of the error and the names of files, skills, and connectors. That material could include conversation and document content.

The add-in now removes the error text, a failed tool's input, and those names from the fields known to carry them before it sends a report. The filter matches field names, so text in a field it does not name stays. Tomasz can keep the old description, dated as applying until November 2026.